An engineering director at a hospital-scheduling software vendor is about to give Claude Code to all 120 developers at once. His forecast so far is a spreadsheet that multiplies headcount by a number he heard at a meetup.

A better way to estimate Claude Code spend for a team is to start with a small pilot group and use the cost-tracking tools to establish a baseline before the wider rollout. The reason is that per-developer costs vary widely with model selection, codebase size and usage patterns.

Pilot members can run this at the Claude Code prompt:

```text
/usage
```

Under the **Session** heading they find the current session's token usage and an `Estimated cost`. That dollar figure is a locally computed estimate, not authoritative billing, and the totals reset when `/clear` starts a new session (v2.1.211 and later), so members should note them first.